Model Garden is where an admin enables Claude models on Vertex AI, according to the `claude-for-msft-365-install` setup guide for the Claude Office add-in. The work is manual because accepting the EULA has no API. The admin opens this page and confirms that a model shows **Enabled** for their region:

```
https://console.cloud.google.com/vertex-ai/publishers/anthropic?project=<PROJECT_ID>
```

If the model shows "Request access" instead, the admin clicks through, accepts the terms and waits for it to be enabled.